**Decision guide: questions to settle before a stakeholder summary goes out**

The stakeholder-summary skill belongs to the commercial-legal plugin in Anthropic's claude-for-legal GitHub repository. It directs Claude to turn a contract review into a brief note for a business owner. Several choices depend on the plugin's configuration file, `~/.claude/plugins/config/claude-for-legal/commercial-legal/CLAUDE.md`.

**Which header goes on top?** Claude prepends the work-product header found in the file's `## Outputs` section. The version varies with the user's role, for which the skill points to `## Who's using this`.

**Is the summary leaving the legal-privileged circle?** If it is being forwarded to a business stakeholder, a counterparty or a vendor, for example, a comment in the template says to remove the header. The same comment says to confirm the correct marking for the jurisdiction and the matter before forwarding.

**Does the draft say the renewal is tracked?** Phrases like "I've added it to the tracker," "tracked" and "set a reminder" all require proof that `renewal-tracker`, the plugin's skill for tracking renewals, has been run for this contract. Claude looks in the outputs folder or the matter folder for an output naming the counterparty or agreement.

- If that output exists, the statement can stay.
- If it is missing, Claude either runs `renewal-tracker` before writing, or drops the claim and lists "Add to renewal tracker — not yet done." as an action item.

According to the skill, asserting an entry that doesn't exist does more harm than offering no reassurance, because the stakeholder would rely on a reminder that never fires.

**Which channel carries it?** The configuration file decides. For Slack, the summary is kept under 150 words. For email, the standard format is sent as it stands.